A web-app testing agent changes into the project folder, exports a variable and starts a dev server in the background. Usually later commands find everything in place. Occasionally the variable is gone or the server has died.

Both symptoms fit how `bash` works in a cloud environment for a Claude Managed Agents session with async tools, where the agent runs scripts while it keeps working. All scripts of a thread share that thread's shell, so one call can wait for the running call to end. Working directory and environment variables can carry over between calls, even across scripts, but the shell can restart at any time. Have each call set what it needs.

The background server is fragile too. It doesn't keep the session `running`, it can outlive an interrupt, and it can stop when the sandbox receives no calls for a few minutes.